**I'm curious about the backstory here. What problem did Justin Steele run into before he started Kindora?**

Steele needed funders for his own nonprofit and couldn't find a useful tool. In 2024 he co-founded Outdoorithm Collective, a nonprofit connecting urban families with nature experiences. He had $30,000 in the bank, dwindling fast, and hundreds of families waiting to go on trips. The prospecting tools he found were either prohibitively expensive or unhelpful. One platform, for which he paid $4,000, returned 3,000 matches with no meaningful filtering. "Structuring unstructured information is AI's superpower," Steele said in Anthropic's Kindora case study. "How are you not using these models to make these matches?" He then decided to build his own solution.